**Glossary of design terms from Anthropic's commerce agents guide**

These entries draw on Anthropic's guide of September 2, 2026. Anthropic wrote it after a year of building commerce agents with Claude alongside retailers, marketplaces, and travel, entertainment and telecom providers. It reported that those agents were in production and that enterprise customers had seen larger carts and more efficient seller operations.

**Shared architecture.** What those agents had in common: Claude in an agent loop, with a set of skills, tools and a strong eval suite.

**Agent skill.** Instructions that load into the main agent, which already holds the whole history. Skills offer per-domain modularity and context control similar to what subagents offer. The merchant agent in Anthropic's `anthropics/commerce-agents` reference implementation shows the pattern, with one skill per operational domain: `performance-insights`, `catalog-listings`, `inventory-operations`, `pricing-promotions` and `marketing-campaigns`.

**Handoff tax.** The price of passing work to a subagent, which skills avoid. In Anthropic's comparisons across several enterprise deployments, a single agent with skills consistently outperformed the subagent design and the one-prompt-for-everything design on quality, often with lower cost and latency per task.

**Hand-off.** A transfer in which a domain's purpose-built agent takes over the task and deals with the user directly, through its own loop, until the task is done. It can be the right move where a pharmacy or financial-services experience already runs a dedicated agent with its own compliance surface.

**Delegation.** An arrangement in which the orchestrator keeps the conversation and bounces the domain agent in and out within a single turn, degrading on every exchange.

**Ownership of the conversation.** The distinction between the previous two terms. A hand-off makes the domain agent the user's counterpart, while delegation leaves the orchestrator in that position.